**House rules for steering a long cached conversation on the Claude Messages API**

These rules rest on Anthropic's tests of October 20 and 21, 2026, on Claude Fable 5.1, Claude Opus 5.5, Claude Sonnet 5.5, and Claude Haiku 5.5. A cache read reuses stored prompt tokens, and a cache write stores them anew.

**Put new text late.** On a conversation of about 101,000 tokens with the 5-minute cache, a 25-token system message mid-conversation read the whole history and wrote only itself. So did a status line closing the newest user turn. In the system prompt, at either end, the same text forced all 101,000 tokens to be written.

**Separate single rewrites from recurring ones.** The request following a top-level effort change, an addition to the end of the system prompt, or a mid-conversation system message read the new prefix. A fresh status line at the front of the system prompt rewrote everything again.

**Do not avoid a late beta header for the cache's sake.** A first per-message effort change may introduce one. In conversations with one-word replies, such requests read all previously cached content 54 times of 54, and headerless system messages did so 15 times of 15.

**Know the list-price stakes for one request's prompt side.** Claude Opus 5.5 cost $0.50 with a system prompt edit, $0.41 with a top-level effort change, and $0.020 with a system message or per-message effort change. Claude Haiku 5.5, at long context prices because the prompts topped 100,000 tokens, cost $0.063, $0.052, and $0.005 for the edit, the effort change, and a read.

**Expect possible rejection.** A system prompt edit on a request that returns an earlier thinking block can get a 400 error on the Claude API for all four models.